A stored conversation with Claude holds more than a customer should read. In Anthropic's Python and Streamlit support chatbot example, it includes two setup messages at the start and any tool use blocks added along the way. The app filters both out when drawing the transcript. Slicing from index 2 removes the setup pair, and a string check lets only plain text through to `st.chat_message` and `st.markdown`:

```python
for message in st.session_state.messages[2:]:
    if isinstance(message["content"], str):
        with st.chat_message(message["role"]):
            st.markdown(message["content"])
```